`anthropic-workspace-id` is the request header that carries the workspace ID on Claude API calls. With the Anthropic Python SDK, it is set when the API key is a personal key or a service account key scoped to the organization. The SDK has a per-request option for selecting the workspace.